`forceLoginMethod: "gateway"` and `forceLoginGatewayUrl` are Claude Code settings that make the `/login` command open on a particular Claude apps gateway. Version 2.1.295 added support for them in a user's own settings. That support has a condition: it applies on machines with no managed settings.

```
forceLoginMethod: "gateway"
```